**An organization-managed @Claude in Slack**

An organization that wants @Claude available in Slack, under the organization's own management, has a product built for that. Behind it is the cloud infrastructure that also runs Claude Code cloud sessions, the sessions in which Claude Code works in the cloud. This Slack presence, managed at the organization level, is named Claude Tag.